Seeing only a collapsed stub where Claude's extended thinking should be is the default behavior in an interactive Claude Code session: the Anthropic API redacts the thinking blocks. To get full thinking summaries when you expand thinking with `Ctrl+O`, set `showThinkingSummaries` to `true`. This Boolean defaults to `false`, and leaving it unset has the same effect. A User, Project, Local, or Managed settings file can hold it.

```json
{
  "showThinkingSummaries": true
}
```